A support manager is moving to another department, and the how-to videos she recorded in Zoom need to belong to her replacement. The IT technician handling the change wants to hand them over by API and then find out how the handover is going.

The Zoom Clips API has two operations under its Transfer tag for this, shown in the Clips reference of the partner-built Zoom plugin for Claude:

```
POST /clips/transfers            Transferclipsowner
GET  /clips/transfers/{taskId}   Transfertaskstatuscheck
```

`POST /clips/transfers` transfers the owner of clips. `GET /clips/transfers/{taskId}` checks the status of a transfer task, identified in the path by `{taskId}` and not by a clip identifier. The technician uses the first to make the transfer and the second to check on the task. The reference advises confirming each operation's exact scopes on its Zoom API Hub page first.